**Briefing: the Aiven plugin for Claude**

Aiven is a plugin listed in the Claude plugin marketplace on claude.com, at https://claude.com/marketplace/plugins/aiven. Its purpose is deployment: through Aiven, a user can stand up managed databases, streaming and apps. The listing names four technologies outright, which are PostgreSQL (also shortened there to "pg"), Kafka, OpenSearch and ClickHouse, and it says that other databases, streaming and apps are covered as well. The four names are therefore examples of what can be deployed and do not make up the full range.

On cost and speed, the marketplace listing makes two claims in a single line: "Free tier available, up and running in minutes." Both statements come from the plugin's own listing.

Three components ship with the plugin, one connector and two skills:

- The connector is called Aiven, the same name as the plugin, and it connects to `mcp.aiven.live`.
- The first skill is `aiven-getting-started`.
- The second skill is `aiven-postgresql`.

The connector is the component that links to Aiven's address, while each skill carries a description of the kind of task it should be used for. The marketplace page shows all three under the heading "What's included" and offers an "Add to Claude" link for the plugin.